Two background jobs ran in one session for a birding-tour operator: one compared lodges, the other drafted itineraries. The developer needs the token consumption of the lodge job alone.

Each job is a workflow run in Claude Managed Agents (dynamic workflows, beta, header `managed-agents-2026-04-01`): one execution of an agent-written program whose agents work in session threads. A run's usage is computed from those threads:

1. List the session's threads.
2. Send each response's `next_page` back as `page`, and stop when `next_page` is `null` or missing. In the Python SDK the empty value is `None`.
3. Keep the threads whose `workflow_run_id` equals the lodge run's ID.
4. Skip any thread that has no `usage`.
5. Add the token counts in `usage` across the threads that remain.

Stopping after the first page can leave threads uncounted.